For a console line that shows a request's label next to Claude's reply, a C# program using the Message Batches API adds `using System.Linq;` and chains two LINQ calls onto the content of the successful message. The first unwraps every block to its `Value`. The second filters by type, and the Anthropic C# SDK type that exposes the reply as `.Text` is `TextBlock`.

```csharp
if (item.Result.TryPickSucceeded(out var ok))
{
    foreach (var text in ok.Message.Content.Select(b => b.Value).OfType<TextBlock>())
    {
        Console.WriteLine($"{item.CustomID}: {text.Text}");
    }
}
```